AI Fluency for Scientists, a beta course on Claude Academy, includes the lesson "Change how you ask questions to get answers you can validate." Its key takeaway is that the way a question is asked changes how Claude arrives at its answer. When an answer matters, the user should ask in a way that lets them validate how Claude got there, for example in a form that shows the underlying assumptions.